Three tool names about banking (`bank_reconciliation_report`, `bank_reconciliation_status`, `bank_review_queue`), two about cash (`cash_forecast`, `cash_position`) and two about aging (`ap_aging`, `ar_aging`) appear in the tool list of the Taokeh connector for Claude. Alongside them are `asset_register`, `balance_sheet`, `business_snapshot`, `channel_summary` and `counter_day`. Taokeh is accounting software for Malaysian small businesses, and its connector is in the Claude marketplace.